Controlling where a Claude model actually runs on Claude Platform on AWS requires either an `inference_geo` value in every request, which Claude 4.6 and later models accept, or a workspace default. Something that looks like it should do the same job does not. It only selects the gateway endpoint and sets the scope of IAM, CloudTrail and billing resources on the AWS side. That something is the AWS region to which the workspace is bound.